Activity is the object type of every item in `data` when the Claude Compliance API returns its Activity Feed. Six top-level fields are common to all of them:

- `id`: a unique string
- `created_at`: an RFC 3339 string giving the time the activity occurred
- `organization_id` and `organization_uuid`: the organization scope
- `actor`: who or what performed the activity
- `type`: the kind of activity, such as `claude_chat_created`

Further fields depend on the type. Chat events can carry `claude_chat_id`, and file events can carry `claude_file_id`.